**Which metrics does Claude Code export over OpenTelemetry?**

*Before I build a dashboard, what's the full list of Claude Code metrics, and what units are they in?*

There are eight. Five are counts with no OpenTelemetry unit string:

- `claude_code.session.count`: sessions started
- `claude_code.lines_of_code.count`: lines of code modified
- `claude_code.pull_request.count`: pull requests created
- `claude_code.commit.count`: git commits created
- `claude_code.code_edit_tool.decision`: permission decisions for code editing tools

Three carry a unit:

- `claude_code.cost.usage`: session cost, in `USD`
- `claude_code.token.usage`: tokens used, in `tokens`
- `claude_code.active_time.total`: total active time, in `s`

Every one includes the standard attributes, the shared labels such as `session.id` and `organization.id`. The three units are omitted when `prometheus` is the sole exporter in `OTEL_METRICS_EXPORTER`.